**Getting a Claude Doc's text or a Claude Sheet's data**

The text of a Claude Doc and the data of a Claude Sheet are not in the Artifact's multi-file version, which contains just the web page used to display them. For that reason the Claude Compliance API's version download (`GET /v1/compliance/apps/code/artifacts/{artifact_id}/versions/{version_id}`) answers such a version with `422` `multi_file_unavailable`, and adding `multi_file_format=zip` changes nothing. To obtain the text or data, call the Artifact's content endpoint, `GET /v1/compliance/apps/code/artifacts/{artifact_id}/content?multi_file_format=zip`.